# Decision guide: the supply-chain roles and the system inventory in ai-governance-legal

The cold-start-interview skill of Anthropic's ai-governance-legal plugin (claude-for-legal repository) helps a user sort each AI system into an EU AI Act role. The questions below follow the skill's definitions for systems a company passes along or builds into products. Ask them about one system at a time.

**Do you put the AI system into a product sold under your own name or trademark?** Then you are a product manufacturer, and the skill treats you as the provider for that product.

**Do you bring the system into the EU from a provider established outside the EU?** That makes you an importer.

**Are you established in the EU and acting on behalf of a non-EU provider?** The role is authorized representative.

**Do you make the system available on the EU market without being its provider or importer?** You are a distributor.

The next choice is when to record these answers in the system inventory.

- **Now.** If you accept the skill's offer, Claude walks through 1-3 systems, running the Add flow and classification walk-through from `ai-governance-legal/skills/ai-inventory/SKILL.md` for each one. Results are saved to `~/.claude/plugins/config/claude-for-legal/ai-governance-legal/ai-systems.yaml`.
- **Later.** Remaining systems, or all of them if you skipped the step, can be added with this command:

```
/ai-governance-legal:ai-inventory add
```

- **Not at this time.** If you decline, or your jurisdiction footprint excludes the EU, the skill notes that in the plugin config and moves on. The inventory can still be populated afterwards.